A script that tries to copy a secret out of Claude Tag has no request to make, because no endpoint sends that value back. An Enterprise Admin API key with the `read:claude_tag` scope can list and retrieve Bundles, the named sets of access that Claude uses in Slack, without ever seeing a credential's secret. That limit holds across the Claude Tag API (beta, Claude Enterprise organizations only): a Bundle's secrets can't be read.